**Q: How do I hook Claude Cowork up to the systems we already use? And who decides what it can get into?**

In Claude Cowork, go to Customize → Connectors. Connectors let Cowork work directly with your systems, which makes it more powerful. You control the permissions and access. For a task such as turning a variance workbook into executive slides, the relevant connectors are Microsoft 365 (for the workbook and the .pptx), Google Drive (for last quarter's deck and the brand template) and, optionally, NetSuite (for actuals from the general ledger). All three are set up in that same Customize → Connectors location.